A developer adding customer-paid Claude calls to an invoice-coding tool for bookkeepers puts a `billing_policy` in the request for the first time. The Claude API rejects it with 400 `invalid_request_error`, and the response has no error code.

`billing_policy` is part of linked billing, a beta feature on the Claude API that lets a linked customer's Claude organization pay for a request, for example with `bill_to: "user_profile"`. Two mistakes involving it produce this same codeless 400, so both deserve a check.

The first is a missing beta header. Any request that sends `billing_policy` needs `user-profiles-billing-2026-10-01`, and adding it resolves that case. Only requests that send `billing_policy` need this header.

The second is a fault inside `billing_policy` itself, where a field is missing or invalid. That case is fixed by correcting `billing_policy`.